**I answered `allow` on a paused `agent.custom_tool_use` event, yet my tool never ran. Doesn't approval trigger it?**

Approval grants permission only. In Claude Managed Agents (beta header `managed-agents-2026-04-01`), a custom tool is one your client executes, and allowing its call leaves that job with you. A paused custom call therefore takes three steps: confirm it, run the tool, and report the output. Both replies are POSTed to `/v1/sessions/$SESSION_ID/events`.

First the confirmation:

```json
{"events": [{"type": "user.tool_confirmation", "tool_use_id": "sevt_abc123", "result": "allow"}]}
```

Then, after your code has run the tool:

```json
{"events": [{"type": "user.custom_tool_result", "custom_tool_use_id": "sevt_abc123", "content": [{"type": "text", "text": "No linting errors found."}]}]}
```

Your flow stopped after the first step, so add the execution and the `user.custom_tool_result` event.